How many beta headers does a request need when it archives an agent or fetches an agent's version history on Claude Platform? One is listed as required. Those operations act on agent configurations in Claude Managed Agents, a beta feature in which each agent bundles a model, system prompt, tools, MCP servers and skills. The header that such requests need is `managed-agents-2026-04-01`.